A reconciliation script at a semiconductor design house raises an alert whenever a desktop Claude conversation it expects is absent from the list or comes back as 404. Some of those alerts are not faults. The Compliance API session endpoints on Claude Platform, available to Claude Enterprise organizations, do not return local sessions (those that run on users' machines) for which zero data retention (ZDR) is in effect. Such sessions are excluded from list results at `/v1/compliance/apps/sessions/local`, and the retrieve and messages endpoints return 404 for them. Where ZDR applies, the script should treat both the shorter list and the 404 as the defined behavior and record the session as unavailable instead of paging the on-call developer.